Scheduling in Claude Cowork lets a task run automatically, and Austin Lau of Anthropic uses it for his weekly reporting. Writing in June 2026, he said the report now runs on its own every week. Work that used to take him roughly 30 minutes a week takes five. Those remaining five minutes go to the part that needs his judgement: filling in missing context and workshopping the callouts.